**After updating, Claude Code warned me at start-up about my allow rule `Bash(PORT=* npm run dev)`. Is that new?**

Yes, that warning came with Claude Code 2.1.323. At start-up, Claude Code now warns about Bash allow rules that have a `*` in a variable's value, and `Bash(PORT=* npm run dev)` is the example given in the changelog: the `*` stands as the value of `PORT`.

Two other messages were added in the same release. When a plugin's language server can't start, a warning names the server and what to check. And when Claude Code finds Perforce settings while Perforce mode is off, it shows a one-time startup notice naming `CLAUDE_CODE_PERFORCE_MODE`.